# One terminal session, annotated: staging a new release of self-hosted Claude Managed Agents on Docker Compose

These commands stage a new release while the old Docker Compose stack keeps running. They assume a stack with one extra Compose file and the custom project name `agents`.

```bash
unset ANTHROPIC_BASE_URL ANTHROPIC_API_KEY ANTHROPIC_AUTH_TOKEN
export COMPOSE_FILE=docker-compose.yml:docker-compose.egress.yml
export COMPOSE_PROJECT_NAME=agents
umask 022
```

The `unset` line clears three variables that Compose would otherwise hand to the server, which would then use them for model calls.

`COMPOSE_FILE` is needed when the stack has extra Compose files, and it must name all of them. The list includes `docker-compose.yml` itself and `docker-compose.override.yml` if there is one. `COMPOSE_PROJECT_NAME` is needed only for a stack with a custom project name.

`umask 022` applies when the shell's umask is stricter than `022`. Skip it under a stricter mask and the new stack won't start.

Next, place the new archive in a permanent directory, since the new stack will run from that location. Change to the old stack's Compose directory, the one holding its `docker-compose.yml`, and run the following with the old stack still up. `<directory>` is the full path of the permanent directory, and `<archive>` is the file name without `.tar.gz`.

```bash
releases="<directory>"
tar -xzf "$releases/<archive>.tar.gz" -C "$releases" &&
sh "$releases/<archive>/compose/keep-names.sh" && cp .env compose.config.yaml "$releases/<archive>/compose/"
```

The chain extracts the archive, runs `keep-names.sh`, and copies the settings. That script writes the database and volume names into `.env`, which is how the new stack locates the existing data. Should any command fail, fix the error first and edit the new files afterward.